A mobile developer corrects the same error in her AI agents' work three weeks running and wants a routine that keeps it from coming back.

One routine appears in Anthropic's article "Building effective human-agent teams." An Anthropic engineering leader, who was using agents to work through a new team's big backlog, joined his team in asking the agents every week to compile a weekly report that included "lessons & missteps." The purpose was for the agents to keep track of mistakes and avoid making them again. Over time, the leader was able to give his agents more and more complex code changes and spend less time guiding their day-to-day tasks. The habit fits a practice the article lists for building trust: asking agents to review their own misses so work improves. The developer could request the same kind of report each week.